Working on a small laptop screen, a web designer named Amara keeps opening and closing the changed-code view, the page preview, and the command line while Claude Code edits her site. In the Code tab of Claude Desktop these views are panes, and the keyboard controls them. On macOS:

- **Cmd+Shift+D** toggles the diff pane.
- **Cmd+Shift+B** toggles the Browser pane.
- **Cmd+Shift+S** selects an element in the Browser.
- **Ctrl+\`** toggles the terminal pane.
- **Cmd+\\** closes whichever pane has focus.
- **Cmd+;** opens a side chat, where she can ask a question that uses the session's context without derailing it.

On Windows or Linux, Amara would swap Cmd for Ctrl. The terminal shortcut begins with Ctrl, so it needs no change.